**Decision guide: choosing a database MCP server**

The claude-automation-recommender skill in the Claude Code Setup plugin matches a project's database setup to an MCP (Model Context Protocol) server, a connector between Claude and an external tool or service. Its reference lists five database servers.

**If the backend or database is Supabase,** choose Supabase MCP. The detection signal is `@supabase/supabase-js` in the dependencies. The skill also lists combined auth and database needs, as in user management apps, and real-time features such as live data sync. With this server, Claude can query tables, manage auth and interact with Supabase storage directly.

**If the backend is Convex,** choose Convex MCP. Convex puts a reactive database, server functions, auth, storage and scheduling on one platform. Evidence includes `convex` in dependencies, a `convex/` directory or `convex.json` at the repo root; `useQuery`, `useMutation` or `useAction` from `convex/react`; `convex/react-native` for mobile; and `@convex-dev/agent` for AI, chat or agent features. The server is run with:

```
npx convex mcp start
```

It lets Claude introspect the live deployment, meaning its tables, function specs, env vars and logs, and execute queries and mutations against it. Its tools include `tables`, `function-spec`, `data`, `run-once-query`, `logs` and `env list/set/get`.

**If the project needs direct PostgreSQL access,** choose PostgreSQL MCP. The listed cases are raw PostgreSQL with no ORM layer, database migrations and schema management, data analysis with complex queries, and debugging data issues by inspecting the actual data.

**If the database is Neon serverless Postgres,** choose Neon MCP.

**If the database is a Turso/libSQL edge database,** choose Turso MCP.